A 3D-printing bureau's agent kicks off slow slicing jobs. After moving to the company's own server, the developer looked for the script that the agent would write to launch them and found individual tool calls instead.

Nothing is broken. Async tools behave differently on a self-hosted Claude Managed Agents server: an agent with async tools makes each call itself rather than writing a script. Code that monitors sessions should expect direct calls.

The inference provider, meaning the place where the server sends model calls, adds a restriction. If the server uses a model gateway or Amazon Bedrock in AWS GovCloud, create sessions without async tools. Should the bureau later route its model traffic through a gateway, its session-creation code has to leave async tools out.